**I administer Claude Code for our company and want our own plugin's mods to run ahead of any mods developers install. How do I do that, and is there anything I could break?**

Use `prependPlugins` in managed settings. It lists the managed plugins whose mods run before every mod a user installs, and they run in the order you list them.

The thing you could lose is the built-in guard. Once you set `prependPlugins` in managed settings, you need to name `sec-default@builtin` in the list to keep it:

```json
{
  "prependPlugins": ["acme-guard@acme-tools", "sec-default@builtin"]
}
```

Here `acme-guard@acme-tools` is an organization's plugin, written as `plugin-name@marketplace-name`. Claude Code skips any id in managed settings whose plugin doesn't count as your organization's.